After editing `src/tau2/agent/llm_agent.py` so that tau2-bench reads `TAU2_AGENT_THINKING` and `TAU2_AGENT_EFFORT`, a machine-learning engineer hesitates. If her edit is silently doing nothing, a long and paid-for comparison would measure the same settings over and over.

The eval-audit-and-sweep skill in Anthropic's "Picking the Right Model" workshop includes a pre-sweep sanity check for this. A sweep is a run of one eval across models and inference parameters. Before starting it, she runs 2-3 tasks with the thinking and effort knobs on and again with them off, to confirm that the patch is actually plumbed through to the model call. The fastest thing to look at is the cost that tau2-bench prints in the terminal's `Agent Performance Metrics` panel, which needs no parsing of result files.